For private repositories, `authorization_token` is effectively necessary even though the `github_repository` resource in Claude Managed Agents (beta) marks it optional. Leave it out and the session still gets created; the problem arrives afterward, when cloning the private repository fails. A successful session-creation response is therefore no proof that the code reached the sandbox. The token supplied for a private clone needs the GitHub `repo` scope.